After leaving a salaried job to consult alone, a software tester wants to see how the tax on working for oneself gets calculated. The quarterly estimate example in the tax-season-organizer skill, part of Anthropic's Small Business plugin, works out self-employment (SE) tax in two multiplications. Annualized net profit times 92.35% gives the SE base, and the SE base times 15.3% gives the tax. With the example's USD 142,000 of annualized net profit:

```
SE base:   USD 142,000 × 92.35%  = USD 131,137
SE tax:    USD 131,137 × 15.3%   = USD 20,064
(Soc. Sec. cap at USD 176,100 — not hit, full rate applies)
```

The last line carries a condition the tester should keep in mind. The full 15.3% rate applies here because the Social Security cap, given as USD 176,100 in the example's 2025 scenario, is not hit.